**For Google Cloud's secret manager on self-hosted Claude Managed Agents, I assume I set `secret_store.region` just like on AWS?**

No. `secret_store.region` applies to `aws_secrets_manager` only, where it is required and names the AWS Region that holds the secrets. With `gcp_secret_manager`, the required location setting is `secret_store.project` (`CMA_SECRET_STORE__PROJECT`), the ID of the Google Cloud project that holds them.

```yaml
secret_store:
  type: gcp_secret_manager
  prefix: agents-
  project: my-project-id
```

Azure has its own counterpart. `secret_store.vault_url` applies to `azure_key_vault` only, is required there, and takes the key vault's URL, such as `https://my-vault.vault.azure.net`. None of the three settings has a default.